Amara, who designs mobile games, has a page of handwritten notes about her project, her role and her AI habits. She wants them turned into something that she can drop into any new chat, and she isn't sure what to ask for.

Part II of the builder brief exercise in Claude Academy's "AI Fluency for builders" course gives the steps. A builder brief is a reusable context document given to AI at the start of a project. Amara opens Claude, though any AI assistant works. She says that she is a builder and wants to create a reusable context document for future AI collaboration. She shares her self-reflection answers and asks for a draft that she can paste into future sessions. Her message could read: "I'm a builder creating a reusable context document for future AI collaboration. Here are my answers. Draft a brief I can paste into future sessions."